A developer arriving from a traditional organization would recognize the stage names and purposes, and those stages double as natural security gates, even though the process around them has changed. Work is compressed and led by prototypes and dogfooding (internal adoption) more than by long planning; frontend, backend and design roles blur; reviews still involve humans but are also run through agentic loops. This is how Jason Clinton, Anthropic's Deputy CISO, characterized Anthropic's software development lifecycle in his July 21, 2026 article.